Aisha, a student writing her first Claude Code plugin, lists a command file in `plugin.json` as `commands/foo.md`. The file is right there on disk, yet validation fails.

The missing piece is a prefix. In a plugin manifest, each component path is relative to the plugin root and has to begin with `./`, so the working value is `./commands/foo.md`.

Two keys accept one extra form each. `skills` also takes `"."`, and both `"."` and `"./"` mean the plugin root itself. `mcpServers` also takes an `https://` URL to an MCP bundle, which must end in `.mcpb` or `.dxt`. A manifest that uses the rule and both exceptions looks like this:

```json
{
  "name": "study-helper",
  "commands": ["./commands/foo.md"],
  "skills": ["."],
  "mcpServers": "https://example.com/server.mcpb"
}
```

For every other component key, Aisha writes the path with `./` in front.